**Q: So I'm poking around the PlanetScale connector for Claude and wondering about two things. Can it pull up my PlanetScale Insights data? And if I get stuck, is there a way to look through the docs with it?**

There is a tool for each. Insights data comes through `planetscale_get_insights`, and Insights is one of the five things the connector's Claude marketplace listing says it gives access to, together with PlanetScale organizations, databases, branches and schema. Documentation is handled by `planetscale_search_documentation`, which is the only search tool among the connector's 15. Both are distinct from the tools that run queries on a user's Postgres and MySQL databases, namely `planetscale_execute_read_query` and `planetscale_execute_write_query`.